A freelance developer is wiring a gym's sign-up form to Salesforce. His script must add a member, look the member up, correct a typo and remove a test entry. The salesforce-api skill in Anthropic's claude-tag-plugins repository documents four Salesforce REST API calls for this, where `{type}` is the sObject (record type) name, such as `Contact`.

`POST /sobjects/{type}` creates the record from a body that maps fields to values, and it responds with `{id, success, errors}`. `GET /sobjects/{type}/{id}` reads it; the `fields` parameter takes a comma-separated list, and omitting it returns all fields. `PATCH /sobjects/{type}/{id}` updates the record and returns `204 No Content`, so his code should not expect a body. `DELETE /sobjects/{type}/{id}` also returns `204`. It is a soft delete: the test entry goes to the recycle bin for about 15 days.